**Checking my understanding: if I leave `data_residency` out of a new `anthropic_workspace`, storage is in the US but inference isn't limited to any one geo. Right?**

Correct. `data_residency` is the optional data residency configuration on the Anthropic Terraform provider's `anthropic_workspace` resource, and omitting it produces three defaults: `workspace_geo: "us"` for where workspace data is stored, `allowed_inference_geos: "unrestricted"`, which permits every inference geo, and `default_inference_geo: "global"`, the geo applied when a request omits the parameter.

Those defaults describe a workspace that never had the setting. If you configured `data_residency` earlier and later delete it from your Terraform configuration, the workspace keeps its current value and does not return to the defaults.